To learn whether Claude picked up a push to the repository of trail-report add-ons, a ski resort's developer asks a coworker to go and look. She would rather have a script report the result.

The `sync_status` field on a plugin marketplace, the Plugins API's name for a collection of plugins, holds the outcome of the most recent synchronization. She can fetch it with `GET /v1/organizations/plugin_marketplaces/{marketplace_id}`, using an Enterprise Admin API key with `read:plugins` in a Claude Enterprise organization.

Her script needs to handle six strings and a null. `success` and `in_progress` are the two values that report no failure. The failures are `failed_content`, `failed_transient`, `failed_auth` and `failed_limits`. The field stays `null` until a synchronization is first attempted, and a marketplace whose `source` is `manual` never reaches that first attempt.